# How to Get `ca.crt` to the Claude Console from Another Machine

When Anthropic's mcp-tunnels plugin runs `/create-docker-mcp-tunnel`, the user handles two tasks in the Claude Console: creating the tunnel and copying its domain, then uploading `ca.crt` to register the certificate authority (CA), which turns the tunnel Active. The browser used for that upload is often on a different machine from the one running the container stack, for example a laptop or devbox while the tunnel runs in a remote homespace.

**Move only the certificate.** The file `<deployment-dir>/data/ca.crt` is a PEM of about 1 KB. Never copy `data/ca.key` or `data/tls.key` off the host. The tunnel token is also kept out of the chat, in a locked-down, gitignored `.env`.

**Option 1: print and paste.** The plugin's README calls this the simplest path for a file this small. Print it, then paste the output into the Console's certificate field:

```bash
cat <deployment-dir>/data/ca.crt   # default: ~/mcp-tunnel/data/ca.crt
```

**Option 2: copy with `scp`.** Run it from whichever machine can SSH to the other, because, as the README notes, `scp` can't relay between two remotes. To pull from a homespace onto a devbox after running `coder config-ssh`, use the host `coder.<workspace>`:

```bash
scp coder.<workspace>:<deployment-dir>/data/ca.crt .
# generic form: scp <homespace-ssh-host>:~/mcp-tunnel/data/ca.crt .
```

If the host can reach the devbox, push from the host instead:

```bash
scp <deployment-dir>/data/ca.crt <user>@<devbox-host>:~/
```